The inventory-planner skill in Anthropic's small-business plugin describes its named connectors as "the tested paths, not a wall." If the owner wants to use a tool that isn't connected or listed, the skill has Claude offer `build-connector`. That skill checks the connector directory first and connects through Zapier otherwise, and it never hand-builds against a raw API. Once the connection exists, the tool joins inventory-planner like any other optional connector, under the same approval gates.